Giving a header row one look and the body rows another depends on the pair of cell coordinates in each reportlab styling tuple. From `(0, 0)` to `(-1, 0)` covers the header row, from `(0, 1)` to `(-1, -1)` covers the rows beneath it, and from `(0, 0)` to `(-1, -1)` covers every cell. The command comes before the two cells and its values come after them. Anthropic's pdf skill (anthropics/skills, REFERENCE.md) demonstrates this on sample sales data, passing the tuples through `table.setStyle(TableStyle([...]))`.

```python
table.setStyle(TableStyle([
    ('FONTSIZE', (0, 0), (-1, 0), 14),               # header row
    ('BACKGROUND', (0, 1), (-1, -1), colors.beige),  # body rows
    ('GRID', (0, 0), (-1, -1), 1, colors.black)      # whole table
]))
```